A mobile developer is halfway through reading a permission request in Claude Code when a second request appears and hides the first. He loses his place and has to work out which action he was about to approve.

Claude Code 2.1.287 addressed this by changing the order of waiting permission prompts. They now show oldest first, so a new prompt no longer covers the one being read. He can finish deciding on the earlier request, and the newer one waits behind it.

One exception remains: prompts with a countdown still open on top. If something does appear over the prompt he is reading on 2.1.287, a countdown prompt is the case that the release left unchanged.